**Bash tool definition: the complete JSON object**

The bash tool definition sent to the Claude Messages API is an object with two required keys. `type` carries the tool version, currently `bash_20250124`. `name` accepts one value only, the string `bash`.

```json
{"type": "bash_20250124", "name": "bash"}
```

There is no third key for `input_schema`. The bash tool is schema-less from the developer's point of view, since its schema is built into Claude's model, and that built-in schema cannot be modified by the request.